Engineers at an online retailer have mostly stopped writing long design documents and now settle decisions in chat. The security lead is tempted to mandate the paperwork again so that her review agents have something to read.

Jason Clinton, Anthropic's Deputy CISO, recommends the opposite in his July 21, 2026 article. His enduring principle for the Plan stage of an AI-native software development lifecycle is "Connect security agents to organizational context."

As the planning cycle compresses, he argues, it is much more effective to bring the agents to where context already lives, such as chat threads, prior reviews and the codebase, than to force detailed documentation at stages that may no longer require it. He attaches a caveat that holds under either approach: agents need context outside of the code itself. Anthropic applied the principle by connecting its project security review application to an internal knowledge index.